Finding or removing a key that calls the Claude Compliance API means going to one of two products, depending on the key type. For a Console Admin API key, which offers no scopes to select, open `platform.claude.com/keys/admin-keys`, the Admin keys page of the Claude Console. For a Compliance Access Key, sign in to claude.ai, choose **API** under **Organization settings**, and go to **Keys**. That section of the API settings page handles deletion and shows each key's permissions in the **Scopes** column.